An operations lead at a design agency named a connector `workspace`, since that is what her team calls their shared files. In a Claude Code cloud session, Claude couldn't use it. A teammate said that it used to appear partway through a session, after the list of connectors refreshed.

The name is the problem, because `workspace` is a reserved name. Cloud sessions and Remote Control sessions already skipped a connector with a reserved name at startup. Claude Code 2.1.354 (December 21, 2026) changed them to skip it when the connector list updates as well, so a refresh no longer brings it in.

To use the connector, she has to rename it. She picks a name that isn't reserved, such as `agency-files`, and stops waiting for a list update to load the old one.